On every Fable and Mythos model, thinking blocks from all previous assistant turns stay in context by default. The same holds for Opus models from Claude Opus 4.5 onward, Sonnet models from Claude Sonnet 4.6 onward, and Haiku models from Claude Haiku 5.5 onward. This keep-everything behavior is what a Claude API request gets when it doesn't include `clear_thinking_20251015`, the thinking block clearing strategy of context editing (beta).